# Tabletop exercise: rehearsing MCP tunnel failures with your team

Run this drill with the people who operate a Claude Enterprise MCP tunnel. A facilitator reads out a line from the proxy's log, and participants say what they'd do and where. Include someone with the Owner or Primary Owner role. If your tunnel is a research preview tunnel in claude.ai, the answers assume release 3.0.0 or later.

**Round 1: `DNS lookup failed`.** Accept answers that start inside the proxy's pod or container. From there, participants should verify the route's host and port, DNS, and any firewall or network policy. `upstream connection failed` takes the same answer.

**Round 2: `IP validation failed`.** Ask for the command and the place to run it. The command resolves the MCP server's hostname:

```bash
dig +short docs-mcp.example.corp
```

It runs on the proxy's host, or from a pod in the cluster on Helm.

**Round 3: `tls handshake failed` on every request, with the CA under suspicion.** Participants print the CA fingerprint and compare it with **Certificates** on the tunnel's page. The facilitator then reveals one of two outcomes. If the team's own CA was never added, an Owner adds it to the tunnel. If the CA is revoked or expired, the team replaces the tunnel's CA.

**Round 4: the fix didn't work.** The first move is to read through the log lines, because logs can contain sensitive data. Only then does the team write to its Anthropic account team, sending the tunnel ID and domain, the time of the failure, the tunnel client's `doctor` output, and the log lines.